After a deploy reworded a tool, a few open chats in a bike-shop repair assistant on Claude Opus 5.6 began returning 400 errors. Their thinking blocks fail the prefix check because `tools` changed. A teammate suggests telling the API to discard bad thinking everywhere.

The recovery step is `"drop_block"`, sent on the affected conversation's later requests. The API drops the invalid blocks and the request succeeds. In Python, with `history` holding that conversation's messages:

```python
response = client.beta.messages.create(
    model="claude-opus-5-6",
    max_tokens=16000,
    thinking={
        "type": "adaptive",
        "block_binding": {"prefix_mismatch_behavior": "drop_block"},
    },
    messages=history,
    betas=["thinking-binding-controls-2026-08-01"],
)
```

The beta setting acts on one request, and the blocks stay invalid while the change is in place, so keep sending it for that conversation. Dropping thinking has a cost, so don't send it on all conversations to hide errors.